Client Objective & IPS Reference is part 1 of the Rebalance Rationale Memo template in Anthropic's Claude for Financial Advisors plugin; IPS means the client's investment policy statement. It records the stated objective or risk profile (the template's example is "Moderate Growth, 70/30, ±5% bands"), the date of the IPS and the date of its last review. A bolded line then asks for the governing reference for the memo's figures, which must be "named exactly as the drift analysis's Data Note labels it".